**Q: Before I add the Clerk plugin to Claude, I'd like to know exactly what it exposes. How many tools does it have, and what are they called?**

Two tools appear on the Clerk plugin's listing in the Claude marketplace:

- `clerk_sdk_snippet`
- `list_clerk_sdk_snippets`

Both names refer to SDK snippets, which fits the listing's statement that the plugin gives access to up-to-date Clerk SDK snippets and implementation patterns for sign-in flows, session management and route protection. Note the difference in spelling: the first name ends in the singular `snippet`, and the second begins with `list_` and ends in the plural `snippets`. The Clerk listing gives the tool names only, without parameters or individual descriptions.